Separating tokens written to the cache from tokens served out of it takes two different numbers in the Claude beta Messages API. Input tokens spent on creating the cache entry are reported as `cache_creation_input_tokens`, and input tokens that came from the cache are reported as `cache_read_input_tokens`. A developer who also wants cached tokens split by TTL (time to live) looks at `cache_creation`, which is either null or a `BetaCacheCreation` object. All three belong to the usage object, `BetaUsage`.

```
cache_read_input_tokens: number or null
cache_creation_input_tokens: number or null
cache_creation: BetaCacheCreation or null
```